**Q: I'm a product manager, and our specs run long enough that engineers skim them. How does Chronograph's product team use Claude for the handoff to engineering?**

Chronograph's Product team builds working prototypes as Claude Artifacts and uses them to show engineers what a feature should do. Michael Bridge, Co-Founder and CTO of the private equity portfolio monitoring company, described it in Anthropic's case study: "Product can now create working Claude Artifact prototypes that efficiently convey the key capabilities of new features to engineering, turning PRDs into prototypes at speed." PRDs are product requirements documents. Before adopting Claude Enterprise, Chronograph's product and engineering teams relied on lengthy specification documents that slowed development cycles.